Priya is building an internal assistant for a logistics company. She wants Claude to look things up in the company's outside services and act on what it finds, but her first week went entirely into glue code: describing each function to Claude, wiring each one to a service, and debugging the joins between them.

The Model Context Protocol (MCP) fits her need. MCP is a communication layer that provides Claude with context and tools without requiring the developer to write a lot of tedious integration code. Priya's server acts as an MCP Client and connects to MCP Servers, which are specialized servers that wrap outside services and already hold tools, prompts, and resources. Claude gets to use those pre-built tools, and Priya no longer has to author the integration for each service that an MCP Server covers.